An account number that nobody typed is already sitting in the form. The engineer behind a furniture maker's internal parts-lookup assistant recognizes it as the AWS account that the company used at signup, and the new bucket is supposed to live in a different one.

That form is the **Connect storage** dialog in the Claude Console, where a bucket is connected as customer-owned storage for Enterprise Frontier Safeguards (EFS, in beta) on Claude Platform on AWS. The dialog pre-fills **AWS account ID** with the signup account's ID, but the value is editable. Replacing it with the other account's ID is how to create the bucket in that AWS account.

One more gate follows. No workspace can use the bucket until **Test setup** passes, so the engineer gets a passing test before moving on to the assistant's workspace.